An audit report at a retail chain came out short: it showed twenty permission groups, though the company's Claude Enterprise organization had many more. Diego, who maintains the reporting script, found that it made one request and stopped.

Two fields in the response of the Claude API's List RBAC Groups endpoint, `GET /v1/organizations/rbac_groups`, let a script continue. The boolean `has_more` indicates whether there are more results in the requested page direction. The field `next_page`, a string or null, is a token to provide as the `page` query parameter in the subsequent request.

Diego rewrote the script as a loop. It collects the groups in `data`, checks `has_more`, and while that value is `true` sends another request with `page` set to the `next_page` token. It ends when `has_more` is `false`. The RBAC Groups API works for Claude Enterprise organizations only.